**Q: For the claude-quickstarts Slack Managed Agents bridge, I assume the server has to be running before I configure Slack's Event Subscriptions. True? What comes after that?**

True. Start `bun run dev` first, because Slack verifies the Request URL the moment you save it. Then turn Event Subscriptions on, set the Request URL to `<url>/slack/events` (with `<url>` as your public tunnel address), wait for it to verify, and add the bot event `app_mention`. For direct messages, also add `message.im` and turn on App Home → Messages Tab. Click Save Changes and reinstall if prompted.

Finally, run `/invite @your-bot` in a channel and try `@your-bot hello`. Without the invite, `chat.postMessage` fails with `not_in_channel`.